`client.beta.agents.create` in the Anthropic Python SDK creates an agent in Claude Managed Agents (beta), and its `skills` argument attaches skills, which are filesystem-based expertise resources. This call builds a `claude-opus-5-6` agent with the pre-built Excel skill `xlsx` and one custom skill referenced by its `skill_*` ID.

```python
agent = client.beta.agents.create(
    name="Financial Analyst",
    model="claude-opus-5-6",
    system="You are a financial analysis agent.",
    skills=[
        {
            "type": "anthropic",
            "skill_id": "xlsx",
        },
        {
            "type": "custom",
            "skill_id": "skill_01AbCdEfGhIjKlMnOpQrStUv",
            "version": "latest",
        },
    ],
)
```